**Design note: what a console-only Claude Code policy covers**

*Proposal:* Manage Claude Code policy entirely through server-managed settings in the claude.ai admin console, with nothing deployed to devices.

**Where it is required.** Claude Code cloud sessions in Anthropic-hosted environments can get policy no other way. They don't read an MDM profile or managed settings file from anyone's device.

**Gap 1: Cowork.** Cowork in the Claude Desktop app is built on Claude Code, but its sessions never fetch server-managed settings from the admin console, even for users signed in with Team or Enterprise accounts. Cowork sessions on a user's machine read, by default, that device's MDM or OS-level policy and managed settings file, so covering them means deploying to the device. The console still has some reach: claude.ai enforces its `strictKnownMarketplaces` and `blockedMarketplaces` lists when a marketplace is added from a git repository on claude.ai or through Cowork's **Customize** or **Plugins** page, whether the Cowork session is local, in a full VM sandbox, or remote.

**Gap 2: Claude Tag.** These sessions run in cloud environments without receiving server-managed settings. Claude Tag has its own admin settings for configuration. In a self-hosted environment, its sessions read the managed settings file in the runner image.

**Rollout timing.** A server-managed change that needs approval, for example a new hook or an `env` variable, is held until the developer approves it when Claude Code prompts. Some session types apply it without asking.

*Recommendation:* Keep server-managed settings for cloud sessions, and add device-level policy on machines where Cowork runs locally.